A property rental site in PHP turns tenants' messages into repair tickets. Its code reads `$ticket->room` straight after calling Claude, and one day an error appears because `$ticket` is not an object.

The site uses structured outputs, which make Claude's response follow a schema, through the Claude PHP SDK. There, `$message->parsedOutput()` hands back the model instance only when parsing succeeds. A failed parse yields `null` or an error array. An `instanceof` check narrows the type and excludes both failure values before any field is touched.

```php
use Anthropic\Lib\Concerns\StructuredOutputModelTrait;
use Anthropic\Lib\Contracts\StructuredOutputModel;

class RepairTicket implements StructuredOutputModel
{
    use StructuredOutputModelTrait;

    public string $room;
    public bool $urgent;
}

$message = $client->messages->create(
    maxTokens: 1024,
    messages: [['role' => 'user', 'content' => 'Make a ticket: the kitchen pipe burst.']],
    model: 'claude-opus-5-6',
    outputConfig: ['format' => RepairTicket::class],
);

$ticket = $message->parsedOutput();
if ($ticket instanceof RepairTicket) {
    echo $ticket->room;
}
```